"Is this a standard login method or something invented for one protocol?" Luis, who administers his company's authorization server, asks this when a developer requests credentials so that a daemon can reach a Model Context Protocol (MCP) server with no user involved.

The developer is using the MCP OAuth Client Credentials extension (`io.modelcontextprotocol/oauth-client-credentials`), and it rests on an existing standard. The underlying OAuth 2.0 specification is the Client Credentials Grant, defined in RFC 6749, section 4.4, which Luis can read at https://datatracker.ietf.org/doc/html/rfc6749#section-4.4.

In this flow the client sends `grant_type=client_credentials` to the authorization server's token endpoint and receives an access token without a browser redirect. It then presents that token to the MCP server as a Bearer token. The flow suits unattended systems; when a human should explicitly authorize access, the standard MCP authorization flow applies instead.